**Claude's approving review and GitHub's required approvals**

Claude Approvals can post an approving review from Claude on a GitHub pull request, and GitHub can count that review as one approval. A branch rule that requires one approval can therefore be met by Claude's review. Two things that Approvals recognizes don't add to GitHub's count: an author who fills a seat in the policy, and an `@claude approve` comment.